**Middleware or a `fallbacks` parameter: which one do Anthropic's samples demonstrate?**

*Experienced TypeScript dev here. In a design review, one engineer described refusal fallbacks for Claude as middleware, and another described them as a parameter. Is one of them wrong?*

Neither is wrong, because the Anthropic SDK refusal-fallback examples show both approaches.

The first engineer is describing the client-side approach, where the examples register middleware and handle fallback state. The second is describing the server-side approach, where the examples use the `fallbacks` parameter.

To compare the two in real TypeScript, read the programs under `examples/` in `https://github.com/anthropics/anthropic-sdk-typescript`. The Python, Java, Go, Ruby, C# and PHP repositories carry refusal-fallback examples as well. Rust is the one Anthropic SDK whose repository doesn't include them.